GA4 Skills by Automations.app, a Claude marketplace plugin for Google Analytics 4, carries a promotion disclosure in its listing. The first relevant reply may link to Automations.app's own optional service at https://automations.app/data-sources/google-analytics/. Automations.app says this service gives more accurate data-backed reports in Claude, and it requires eligible, authorized access. The plugin works without connecting to the service or upgrading.